A `global.` prefix, a date and a `-v1:0` suffix are what distinguish one Bedrock identifier for Claude Haiku 4.5 from the other. The ID that has all three is `global.anthropic.claude-haiku-4-5-20251001-v1:0`, and it goes with Amazon Bedrock (bedrock-runtime), the endpoint for InvokeModel and Converse. The ID that has none of them is `anthropic.claude-haiku-4-5`, which is the one for Amazon Bedrock.